The Sales plugin for Claude supports two ways of working. In the connected mode, a user links a CRM (customer relationship management system), a call transcription platform, enrichment tools and chat via MCP, the means by which outside tools are connected to the plugin, and gains richer context. In the standalone mode, the user pastes notes, uploads CSVs (comma-separated values files) and describes the situation directly.